Two requests land on the desk of a moving company's developer. Sales wants the "Quote Estimator" assistant to ask about staircases and use one more tool. Operations wants something that writes packing checklists for crews. Should these be edits, new assistants, or one of each?

Claude Managed Agents draws the line by identity. An existing agent is updated with `POST /v1/agents/{id}` when it is conceptually the same agent with tweaked behavior, such as a better prompt or an extra tool. A new agent is created with `POST /v1/agents` when the persona or purpose is different. The rule of thumb: if it would get the same `name`, update.

The staircase question and extra tool still describe "Quote Estimator", so that request is an update, and it produces a new version of the same agent. The checklist writer has another purpose and would carry another name, so it becomes its own agent.